An absent property and a property explicitly set to null are separate cases in a Claude API JSON response, and the Anthropic Java SDK tells them apart. On the `JsonField` returned by an underscore-prefixed method such as `_id()`, absence is detected by `isMissing()` and a literal null by `isNull()`. When a value is present, you test which type it was provided as: string through `asString()`, whose result is `Optional<String>`, number through `asNumber()`, and boolean through `asBoolean()`.

```java
JsonField<String> id = client.messages().create(params)._id();

if (!id.isMissing() && !id.isNull()) {
    Optional<String> jsonString = id.asString();
}
```